**Porting our agent to Claude Sonnet 5: will the appended system-message trick carry over?**

*Today we add instructions and tools by appending `{"role": "system"}` messages so prompt caching keeps hitting.*

It won't. Mid-conversation system messages are not available on Claude Sonnet 5. That leaves two routes for changing instructions or tools during a conversation. One is to use a model that supports these messages instead. The other is to edit the top-level system prompt or the tools and accept the invalidation. The cache follows the order `tools` → `system` → `messages`, and a change invalidates its own level and every later one. A system prompt edit therefore costs the system and messages caches, and a tool definition edit costs the whole cache.